screening-and-shortlisting is a skill included in the Grasp plugin for Claude. It screens and shortlists Grasp tables or universes, turning them into outputs that are qualified, prioritized, ranked or limited to a top N. The skill works across companies, buyers, targets, peers, competitors, acquirers, investors or deals.